**Q: In Claude for Manufacturing's `data-consolidate` skill, the ERP is the authority for every join key, lots and machines included, isn't it?**

No, those two keys point elsewhere. The skill's join-keys reference gives the lot / batch number the MES (manufacturing execution system) or quality export as its source of truth. That key links material, the parts made from it and the customers who received them.

For the asset ID, the source of truth is the CMMS (computerized maintenance management system) connector or the maintenance export. It links a machine to its downtime and its maintenance history. The ERP is the source of truth for the remaining four keys: part number, production work order number, sales order number and supplier ID / vendor number.